Claude working across Excel and PowerPoint, the capability that lets Claude carry context between the two apps, was released by Anthropic as a research preview. At the time of the "Cowork and plugins for finance" announcement, it was available on all paid plans, on both Mac and Windows. To get started, users download the add-ins for Claude in Excel and Claude in PowerPoint.